**`ListToolsAsync()` in the C# MCP SDK**

`ListToolsAsync()` is the method on a C# Model Context Protocol (MCP) client that returns the tools available on the connected server. It is awaited on the client that `McpClient.CreateAsync()` produced, named `mcpClient` here. Every item in the result has a `Name` property, which the C# example client prints to the console after it connects.

```csharp
var tools = await mcpClient.ListToolsAsync();
foreach (var tool in tools)
{
    Console.WriteLine($"Connected to server with tools: {tool.Name}");
}
```